**Further tools in the Datarails FinanceOS connector**

The Datarails FinanceOS connector for Claude has tools beyond those for reading, aggregating and profiling finance tables. Its marketplace listing also includes these eight:

```
get_currency_rates
list_xl_functions
list_filebox
list_company_profile_sections
get_company_profile_sections
get_org_users
get_connector_status
get_workflow_guide
```

The listing says users of the connector can look up FX (foreign exchange) rates and DR.GET Excel functions and browse their company profile, filebox and org structure.